An analyst named Freya has read access to the database where her team's agent saves its conversations. She wants to read one session in order and needs to know which column gives the sequence.

The team uses the reference `PostgresSessionStore` from the Claude Agent SDK for Python, an example adapter (not maintained as production code) that mirrors session transcripts to Postgres. It stores one row per transcript entry:

```sql
CREATE TABLE IF NOT EXISTS claude_session_store (
  project_key text   NOT NULL,
  session_id  text   NOT NULL,
  subpath     text   NOT NULL DEFAULT '',
  seq         bigserial,
  entry       jsonb  NOT NULL,
  mtime       bigint NOT NULL,
  PRIMARY KEY (project_key, session_id, subpath, seq)
);
```

The column she needs is `seq`, which orders entries within each `(project_key, session_id, subpath)` key. An empty `subpath` marks the main transcript, and `mtime` holds epoch milliseconds. Since `jsonb` reorders object keys on read-back, she should not byte-compare `entry` values.